Ports 8080, 6080 and 5900 on localhost each give a different way into Anthropic's containerized browser automation example. To see the browser that Claude is operating, a user opens the NoVNC view at http://localhost:6080 or points any VNC client at localhost:5900. Prompts go into the Streamlit main UI at http://localhost:8080. These addresses apply to the running `browser-use-demo` quickstart from the `claude-quickstarts` repository.